**Worked example: labelling product reviews overnight with the Batches API**

A shop wants a sentiment label and a product name for each customer review. It uses Claude Sonnet 5.6 with JSON outputs (`output_config.format`), the Claude API feature that holds a response to a JSON schema. Structured outputs work with the Batches API, as they do with streaming, token counting and extended thinking, so the job can run as a batch.

Some reviews name no product, and the prompt tells Claude that the value may be missing. The schema has to allow the same thing:

```json
{
  "type": "object",
  "properties": {
    "sentiment": {"type": "string", "enum": ["positive", "neutral", "negative"]},
    "product": {"type": ["string", "null"]}
  },
  "required": ["sentiment", "product"],
  "additionalProperties": false
}
```

The code that reads the results cannot rely on the batch status alone. On Claude Sonnet 5.6 and Claude Opus 5.6, output that never matches the schema comes back as a billed response with `stop_reason: "schema_enforcement_failed"`, and a batch reports it as `succeeded`. Outside a batch it is an HTTP 200. The SDKs raise no API error for it and make no retry.

Each such result is thrown away whole. Its `content` may be empty, its JSON may stop partway, and any tool call in it must not be executed. The review is then submitted a second time, which can succeed. A request that uses server tools can run them again on that attempt, and on a message thread the resend goes out as a new thread.

A second failure calls for comparing the prompt with the schema to confirm that both ask for the same keys and values. When the input lacks a required value, or is a case the schema can't express, resending rarely helps, so the job logs that review or passes it to a person.